A freelance web developer has a fresh copy of Anthropic's trip-planning app and wants to see how its agents are defined and how to bring them into existence before a client meeting.

In the anthropics/claude-quickstarts version of the road trip planner, a Claude Managed Agents example, those definitions are YAML files under the `agents/` directory. They describe the app's two agents, its environment and its vault. In Claude Managed Agents, Anthropic's hosted runtime for stateful, tool-using agents, the environment is the sandbox that is defined once alongside an agent and then used in sessions.

She creates these resources with the setup script and the `ant` CLI, a command-line tool:

```
./agents/setup.sh
```

This method arrived when the example moved out of anthropics/claude-cookbooks. The `npm run setup` command from the old version is gone.